**`[data-testid="connection-status"]` in the MCP Inspector web UI**

The element matched by `[data-testid="connection-status"]` gives automation two attributes to poll in the web MCP Inspector. `data-status` runs through `disconnected` and `connecting` to `connected` or `error`, and `data-error-message` has the detail of an error. `data-deeplink` concerns deep links, which are Inspector URLs carrying parameters such as `autoConnect`. Its values are `parsed`, `rejected` (a deep link was refused) and `none` (no deep link was given).

```
[data-testid="connection-status"]
```